Eighteen models can think between tool calls on the Claude API without a beta, through either Managed Agents or the Messages API. They are Claude Haiku 5.5; Sonnet 4.6, 5, 5.5 and 5.6; Opus 4.6, 4.7, 4.8, 5, 5.5 and 5.6; Mythos Preview, Mythos 5, 5.1 and 5.2; and Fable 5, 5.1 and 5.2. Two more, Claude Haiku 4.5 and Claude Opus 4.5, do so only in a Messages API beta that relies on the deprecated extended thinking. The feature's name is interleaved thinking.